Claude Cowork removed what HubSpot's Tim B. called the bigger hidden cost of building internal resources: context. Tim B., a Principal AI Technical Specialist, said that before using Cowork, each session meant manually uploading docs and re-establishing context. With Cowork, which can reach local files directly, Tim B. reported that everything now lives in one local folder for the entire build. The comparison appears in Anthropic's Q&A with HubSpot product and marketing leaders.